An operations lead at a bicycle repair chain is reviewing what Claude would be able to do with the apps his team builds. He wants the exact names of the calls that deal with whole apps and the spaces that hold them.

In the Caffeine connector for Claude, which connects to the Caffeine AI app builder, seven tools deal with projects and workspaces:

```
caffeine_create_project
caffeine_delete_project
caffeine_list_projects
caffeine_list_workspaces
caffeine_show_project
caffeine_show_project_preview
caffeine_go_live
```

Every name starts with `caffeine_`. For his review, the connector's approval rule matters as much as the list: read-only actions run seamlessly, while anything that creates, changes, or deletes a project always asks first. Caffeine's listing also says that with the connector Claude can preview each draft and manage every project in one place.